**Q: How does Claude for Financial Services reach provider data? Do I have to learn a query language?**

You ask in natural language. Claude for Financial Services uses Model Context Protocol (MCP) connectors, which link Claude directly to leading financial data providers such as Daloopa and S&P Global. You write your question in ordinary words, and the response comes back with source citations that show where the information came from. To use these connectors, your organization needs Claude for Financial Services plus valid licenses for the data providers you want to connect.